**Controlling which skills Claude can reach in a request**

An app that turns meeting notes into PDFs wants the `pdf` Agent Skill, Anthropic's pre-built package of instructions and files for that format, to be on hand in the execution container. On the Claude Messages API, that choice is made per request by the `skills` list inside `container`. A follow-up request in the same conversation sends the list again, since it is required each time, as is the code execution tool. In Python:

```python
container={"skills": [
    {"type": "anthropic", "skill_id": "pdf", "version": "latest"},
]}
```